**I have a container and click handlers. What's missing for computer use?**

*Docker desktop is up, mouse and keyboard functions work, yet nothing ties them to Claude.*

You've built two of the four pieces that a custom computer use environment needs: a virtualized or containerized environment, and implementations of the tool's actions. The remaining two are:

1. An agent loop that talks to the Claude API and runs the `tool_use` results through your handlers.
2. An API or UI that takes user input and starts that loop.

To see all four working together, look at the reference implementation, `computer-use-demo` in the `anthropics/claude-quickstarts` repository on GitHub. It's meant as a starting point and contains every component required for Claude to use a computer, though building your own to suit your needs is equally valid.